**Q: My rebalance review has no risk analytics. How does it explain that?**

A: Anthropic's portfolio-rebalance-review skill (Claude for Financial Advisors plugin) gives two verbatim lines that replace the report of what was saved. If the advisor didn't agree to the save: "[platform]'s risk and stress-test analytics aren't in this review: they run only on a saved portfolio, and nothing was saved there without your OK." If the platform's security search failed: "[platform]'s risk and stress-test analytics aren't in this review: its security search failed, so no position could be keyed and nothing was saved." These two lines are the only places the review says why the analytics are missing, because "Nothing was saved" alone leaves the reason out.